**Handover memo: you now own our transparency log verifier**

We verify our Access Transparency log (the beta transparency log on the Compliance API) with code we wrote ourselves rather than Anthropic's `axt-verify` tool. That choice gives us work that `axt-verify` users do not have for the February 5, 2027 change; they need to do nothing.

**What changes.** On that date an ML-DSA-65 key starts signing checkpoints, the signed statements of the log's size and root hash. It joins the ECDSA key and does not displace it. Checkpoints served from then on carry a pair of signatures, while older ones carry the ECDSA signature alone.

**Two fixes, both due before February 5, 2027:**

1. The checkpoint parser has to tolerate several signature lines instead of assuming exactly one.
2. The key loader has to read `algorithm` first and pass over any key type we do not support, without attempting to parse that entry's `verifier_key`. The ML-DSA-65 entry shows up in `log_keys`, the array from `GET /v1/compliance/transparency_log/keys`, once the key begins signing.

**Fingerprints to have on file.** Each is the SHA-256 value from Anthropic's published key fingerprints table:

```text
ECDSA P-256  1dff5fe420d49743fe444a04fc17f818eea856699dec2ebbc24df15602c74a58
ML-DSA-65    acf4766bb0f726acbfadbd97c1234eaafdc2ff8442dbc7e56f4b8ac8528d336a
```

**Standing duty.** Watch that table. Anthropic posts a planned new key there no later than 30 days before its first signature, and for a planned rotation `log_keys` includes the key over the same stretch. When the new key is a replacement, enter its fingerprint and switch date in our verifier ahead of the switch date.